When the 👀 reaction is missing from a comment meant to start Claude Code's PR Steward on github.com, look at how the comment was posted and who posted it. Adding the command by editing an earlier comment is one possible cause; commenting from an account without write access to the repository is the other. Confirm that `@claude steward` went into a fresh comment and that you have write access.